For the fastest responses with minimal thinking in the Python Agent SDK, the effort value is `"low"`. Moderate thinking is `"medium"`, deep reasoning is `"high"`, and maximum effort is `"max"`. Extended reasoning is `"xhigh"`, which becomes `"high"` when the model lacks support for it. These five strings form the `EffortLevel` type, which guides thinking depth. A subagent defined with `AgentDefinition` accepts one in its `effort` field:

```python
from claude_agent_sdk import AgentDefinition

reviewer = AgentDefinition(
    description="Reviews code changes",
    prompt="You are a code reviewer. Report issues in the diff.",
    effort="high",
)
```